# First run and later runs: how transparency log verification differs

Every complete verification of an Access Transparency transparency log (beta, served by Anthropic's Compliance API) follows eight steps in order: filter the verifier key set, establish the latest checkpoint, check its origin line, verify its signatures, prove append-only, prove each event's inclusion, re-check events seen earlier, and save. A checkpoint is the log's signed commitment to all entries so far. Several steps change once a saved checkpoint exists.

**Getting the checkpoint.** With nothing saved, the verifier calls the checkpoint endpoint. From the second run on, it asks for a consistency proof starting at the saved tree size, and that response delivers the latest checkpoint alongside the proof.

**Signatures.** A checkpoint just fetched has to carry a valid signature from each required key. The verifier locates the signature line named for its origin whose first 4 decoded bytes match the key's `key_hash`, then checks the rest of the bytes with the key's `public_key`. The saved checkpoint faces a lighter test: one valid signature from a key that was signing when it was saved.

**Events without an index.** On the first run, such events are pre-log history. Afterwards, while the organization is enrolled, no event may newly appear without an index, and none may lose the one it had.

**Re-checks.** An event read again must show the same index and leaf bytes as when it was verified. Coverage is limited to what the run reads: re-reading only recent events re-checks only those. Older events are re-checked by verifying the kept copies again.

Both kinds of run end by saving the verified checkpoint and a record of every verified event, which act as evidence and as the next run's starting point.